**Retrospective: A Claude Routing Launch That Tracked Only Speed**

This fictional retrospective covers a support tool in which Claude assigns incoming tickets to teams.

*What happened.* The engineers picked a single goal on their own, "faster routing," and reported time-to-assignment, the delay between a ticket's submission and its assignment. The number looked excellent. Best-in-class systems often average under 5 minutes, and LLM implementations make near-instantaneous routing possible. The support leads then asked whether tickets closed sooner or cost less, and nobody had the data.

*What was missing.* Success criteria should have been defined with the support team and written as measurable benchmarks, thresholds and goals. That conversation would have surfaced several more metrics:

- **Average handling time** runs from the start of a ticket to its resolution. Many organizations try to hold it under 24 hours for non-critical issues, though benchmarks differ widely by industry and complexity.
- **Agent productivity** is tickets resolved per agent per day or hour. The aim is a 10–20 percent improvement once the new routing system is in place.
- **Cost per ticket** is the average cost of resolving one ticket. Benchmarks vary widely, and many organizations aim for a reduction of 10–15 percent.
- **Self-service deflection rate** is the percentage of potential tickets that self-service options settle before they enter routing at all. The target is 20–30 percent, and top performers reach 40 percent or higher.

*Follow-up actions.* Productivity and cost are both stated as changes after implementation, so the team is now reconstructing the earlier figures to compare against. The support leads will agree on a threshold for each listed metric.